A nightly job summarizes news articles with non-streaming Claude calls. Its owner wants to record how often a declined article was handed to another model, and she keeps a counter in her own retry loop.

The beta refusal fallback middleware in the Claude SDKs marks handovers in the response. For non-streaming requests it retries every refusal, whether or not a credit token came with it. The returned message begins with one `fallback` block per handover, so counting those blocks replaces her counter. The message's `usage` is that of the last request. If the fallback list runs out, she receives the last refusal unchanged.

PHP behaves differently. That SDK adds a `fallback` block only when the retry carried a token, and in that case it fills `usage.iterations` too. A PHP count of blocks would miss tokenless retries.